**Why is there no Anthropic-managed option in the Sealed Safety Data storage setting? Did I miss a step?**

You didn't miss anything. On a workspace's **Enterprise Frontier Safeguards** card, **Sealed Safety Data storage** offers only your own storage, and the setting is required. It determines where Anthropic sends Sealed Safety Data: prompts, responses, and model reasoning encrypted in Anthropic's format.

The card has two storage settings in total. The second one, **Safety Case and Transcript storage**, determines where Anthropic sends Transcripts and Safety Cases. To use Enterprise Frontier Safeguards, which is in beta, you need a bucket in your own cloud account for the Sealed Safety Data.